**Q: Workspace tags are user-defined, so I figured any key name is fine, even something like `anthropic-team`. Is there really no restriction?**

There is a restriction, and that key would break it. Tag keys on an Anthropic Workspace may not begin with `anthropic`, which rules out `anthropic-team`. In the Anthropic Terraform provider, the `anthropic_workspace` data source exposes these tags through its `tags` attribute, a Map of String made up of user-defined string key-value pairs. The rule concerns the start of the key, so a key such as `team` does not run into it. On this data source `tags` is read-only, reporting the tags that the Workspace has.